"Not found" does not always mean a typo in the URL. When a client tries to read a subagent's event stream in a Claude Managed Agents (beta) multiagent session and sends no managed-agents beta header whatsoever, the answer is a 404, the same status that a wrong path or ID produces. The reason is the beta gate on the session thread endpoints: without the header they are absent. Adding `managed-agents-2026-04-01` to the request removes this cause.